# Briefing: Common Slide Failures and Their Fixes

**Subject:** the Common Failures table in the pitch-deck skill, part of the Pitch Agent plugin in Anthropic's financial-services GitHub repository. The skill directs Claude to this table when it fixes formatting issues on existing investment banking slides.

**Text.** Unstructured text dumps are broken into bullets using ✓, × and •. Inconsistent bullets are fixed by defining a style once and applying it to all of them. Where fonts differ across boxes, boxes at the same hierarchy level are standardized. Poor contrast between text and background calls for an audit of every text element.

**Charts.** A chart that was pasted in too small is resized to fill its designated area, and only the chart is pasted. To keep source data from being pasted along with it, Claude selects only the chart object before copying.

**Overflow.** Content that overflows is controlled with explicit box widths. For footnote boxes the skill gives 32.5cm on 16:9 slides and 24cm on 4:3 slides.

**Leftovers and missing pieces.** Arrows typed as text characters (→, ⟹) are replaced with PowerPoint shape objects. Any remaining `[brackets]`, the template's placeholder markers, are searched for and replaced. A missing logo is supplied from the task files, and when the task files contain none, Claude flags the gap to the user.

For several of these entries the table points to the skill's reference files: `formatting-standards.md` for bullet structure, bullet and font consistency and chart sizing, and `xml-reference.md` for arrow shapes.